Out of habit from other terminal tools, Marta taps the left arrow key a lot. In Claude Code, that tap sometimes sends her session to the background and opens a different screen. She searched her `settings.json` options for a way to stop it and tried adding a key to her project file.

The behavior is Claude Code's `←` shortcut, which backgrounds the session and opens agent view. The `leftArrowOpensAgents` setting can turn that shortcut off.

The key lives somewhere other than where she looked. `leftArrowOpensAgents` is a global config key, part of a short group that Claude Code keeps in `~/.claude.json` instead of a settings file. That is a different file from the user settings at `~/.claude/settings.json`, and it is also separate from `.claude/settings.json` and `.claude/settings.local.json`. Marta makes her change in `~/.claude.json`.